Seven stages take a Zoom Video SDK app on iOS from its first token request to its exit. In order, the app requests a token, initializes the SDK, registers delegates, joins the session, starts and stops local media, renders remote state from events, and finally leaves and cleans up. This ordering comes from the page titled iOS Lifecycle Workflow, stored at `partner-built/zoom-plugin/skills/video-sdk/ios/concepts/lifecycle-workflow.md` in the anthropics/knowledge-work-plugins GitHub repository, where it is part of the Video SDK skill of the partner-built Zoom plugin for Claude.